**We have an empty S3 bucket left over from another project. Can I type its name into the Connect storage dialog for Enterprise Frontier Safeguards?**

No. The dialog asks for a new name, and you shouldn't reuse the name of a bucket that you already own.

Enterprise Frontier Safeguards (EFS), which is in beta, offers customer-owned storage: a bucket in your own cloud account that holds a workspace's Sealed Safety Data. In the Claude Console's **Connect storage** dialog, select **Amazon S3** as the provider and click **Continue**. Then enter three details:

- the AWS account ID where you'll create the bucket
- the AWS region where you'll create it
- the name you'll give it, under **New bucket name**

All three describe the bucket you're going to create, so pick a fresh name rather than the leftover one.